Imagine 75 days remain on the certificate that a Claude Enterprise MCP tunnel's proxy is serving, and setup failed during replacement of a setup-created certificate authority (CA). The proxy would carry on with that certificate, and 45 days would pass before the daily renewal flagged anything, since its report begins 30 days ahead of expiry. To avoid this hidden setup failure, stop at **Run setup**, resolve the error, and rerun setup before taking the next step.